In Claude Tag, the Activity Feed has an event for repository changes: a change to a Bundle's repositories records it. A Bundle gives Claude access to GitHub repositories wherever the Bundle is attached in Slack, and it holds a write access list (`repositories`) and a read-only list (`read_only_repositories`). Those two lists are what a repository change alters. The lists can be read and replaced with the Claude Tag API, which is in beta and available to Claude Enterprise organizations only.